**Does web fetch check whether odd file types will fit before handing them to Claude? And does that hold when the fetch runs from code?**

There is such a check. When Claude's web fetch tool retrieves content that is neither text, HTML nor PDF, such as a ZIP file, the API estimates whether it fits in what remains of the context window. If the estimate says it won't, the result can be an error with the code `content_too_large`.

Fetches from dynamic filtering are exempt from this check. Dynamic filtering is the mode in which Claude writes and runs code to filter content before it enters the context. It needs `web_fetch_20260209` or later and is available with Claude 4.6 and later models and Claude Mythos Preview.